To tell whether your company has already applied for the Enterprise Frontier Safeguards beta on Claude Platform on AWS, read the label on its Verification Portal card. When applying is still the next step, the card shows **Apply**. Once an application exists, the label is **View**. From there you either wait for the decision or move on to the terms, and the button on the application's page that leads to them is **Finish setup**.